**`take_finished` and progress updates**

`take_finished` is the function that waits for and collects results in the reference Python loop for async tools on the Claude Messages API. Async tools let an application answer a slow call with a `"running"` result and deliver the outcome later. As written, `take_finished` deals only with calls that finish. Sending progress updates, meaning new output from a call that is still running, requires extending it to collect that output as well. `add_results`, the function that puts results into `messages`, needs a change too.